**The reach of one Tunnels API key**

Among the credentials around research preview MCP tunnels in Claude Enterprise, the Tunnels API key calls for a response that extends beyond a single tunnel. This passage follows that response, starting from a tunnel whose page shows a **Beta token** or says "Use connect tokens for this tunnel."

The first move covers all active keys, not just the suspect one. An Owner (Owner or Primary Owner) goes to the **Tunnels** page in claude.ai, selects **Manage keys** under **Tunnels API**, and revokes each active key. The same step opens the response when a cluster, a host or an Owner's account could be exposed.

Next, the suspicion passes from the key to the tunnels. Each tunnel's Beta token is handled as though it had leaked. Unlike a key, a Beta token offers no **Revoke**; an Owner rotates it, and the tunnel clients using it are disconnected as a result. The Owner also gets in touch with the organization's Anthropic account team.

One group of tunnels takes a different path. A tunnel whose banner reads "This is a beta tunnel" goes through the beta tunnel steps: the custom connectors that point at its domain are removed, the tunnel is archived, and the account team is notified. Archiving is permanent.

Consider an organization with three research preview tunnels, two showing a Beta token and one carrying the "This is a beta tunnel" banner. A single possibly exposed key leads to the revocation of every active key, two rotations, one permanent archive and contact with the account team. The response then closes with a check of each tunnel.